**Who loses access when a role is removed**

Consider two members of a Claude Enterprise group whose custom role grants web search. One of them also gets web search from a second role through another group. If the first role is removed, its permissions disappear from every group that had it, so only the member with the second role keeps web search. The action that causes this is "Delete role," reached through the custom role's menu button.